**Percent-encoding in `OTEL_RESOURCE_ATTRIBUTES`**

`OTEL_RESOURCE_ATTRIBUTES`, the variable that attaches custom key=value attributes to Claude Code's OpenTelemetry export, requires percent-encoding for special characters in a value. Encode any character outside the allowed range, which is US-ASCII without control characters, whitespace, double quotes, commas, semicolons and backslashes. An equals sign inside a value becomes `%3D`, and a space becomes `%20`:

```bash
export OTEL_RESOURCE_ATTRIBUTES="org.name=Example%20Organization"
```